Suppose a private equity firm is looking at a SaaS target called TechCorp, with $45M in revenue and $12M in EBITDA, and keeps its comparables and past diligence reports in Databricks. An analyst can give Claude those figures, ask "What's a fair valuation and how much debt can we support?", and add "Include previous due diligence records in your analysis." With the Databricks connectors added, Claude can reach the firm's tables, custom functions and semantic search index to answer. The scenario illustrates new deal valuation through Claude's Databricks integration.